The Zoom Phone Accounts and Alerts tables in the Zoom plugin's granular-scopes reference, part of Anthropic's knowledge-work-plugins repository, list OAuth scopes that begin with the `phone:` prefix and always end in `:admin` or `:master`. No unsuffixed base scope appears for any endpoint in those two tables. Get alert setting details, for instance, shows only `phone:read:alert_setting:admin` and `phone:read:alert_setting:master`.